**`guest_policy` and its default**

`guest_policy` decides what Claude does while a Slack guest is in the channel. Its value is a guest policy object rather than a string or boolean. Among the channel, its workspace and the organization's Slack defaults, the nearest level that sets it supplies the value. If none does, this object applies:

```json
{"type": "restrict"}
```

The setting is part of the Claude Tag API, a beta for Claude Enterprise organizations only. Java and PHP call it `guestPolicy`; C# and Go call it `GuestPolicy`.